The optional channel-based agent mapping in the Claude Tag gateway sample does not check the agent's organization, a known limitation the sample deliberately accepts. The gateway's cross-organization barrier is the subject check, a pin on your own organization in the token's `sub` claim, made either as an exact pin or as an `organization_principals` entry. A channel mapping bypasses that barrier, so subject pins are preferred. The audience check is not a barrier, because tokens minted for another organization can carry your gateway's audience.